Retrieving, creating, updating, searching and opening drafts in the macOS Drafts app each have matching tools that an AI assistant can call. Retrieval tools include `drafts_get_current`, `drafts_get_drafts` and `drafts_get_draft`. Creation uses `drafts_create_draft`, updating uses `drafts_update_draft`, searching uses `drafts_search`, and opening uses `drafts_open`. The plugin that supplies them is Drafts, a Model Context Protocol (MCP) server listed in the Claude marketplace that works through AppleScript.